The virtual quizmaster at a pub-trivia company runs on Claude Opus 4.8, and hosts want snappier banter between questions. The company's self-hosted Claude Managed Agents server reaches models through its own gateway in the `anthropic-messages` format.

Fast mode, requested by setting `speed` to `"fast"` on the agent, depends on the model. With `anthropic` or an `anthropic-messages` gateway, the server accepts it by default for Claude Fable 5.2, Claude Opus 5.5, and Claude Opus 5. For Claude Opus 4.8 the server refuses it, just as the Claude API does. Stepping back to Claude Opus 4.6 wouldn't help: that model accepts the setting and still runs at standard speed. The developer should move the quizmaster to one of the three accepted models and confirm that the gateway serves it in fast mode, since turns can fail otherwise.